The policy-starter skill, part of the ai-governance-legal plugin in Anthropic's claude-for-legal GitHub repository, drafts a firm AI usage policy for attorney review. It caps the draft's executive summary at three paragraphs. Within that limit, the summary has to say what the policy does, whom it binds, and what the reader has to do before the policy takes effect.